A backend developer at a language-tutoring startup is building an internal admin screen. When a colleague clicks on one of the company's working areas on the Claude platform, the screen should load that one record, and a Save button should write changes back.

Both actions belong to the Claude platform Workspaces API, and both address a single workspace by putting its ID in the path:

```
GET  /v1/organizations/workspaces/{workspace_id}
POST /v1/organizations/workspaces/{workspace_id}
```

The GET request is Get Workspace, and it retrieves the workspace identified by `workspace_id`. The POST request is Update Workspace, and it modifies that same workspace. The developer should wire the Save button to POST, since that is the method for updates on this path. Creating a workspace also uses POST, but on `/v1/organizations/workspaces` with no ID after it.